**Q: I'm an administrator, and an email about a service incident arrived with "Claude for Government" as the sender. We never used to get these. Does Anthropic actually send email like that?**

Anthropic does send this kind of message. Claude for Government release 2026.11.24.1 added emails from Anthropic to administrators on two topics: service incidents and product updates. They show **Claude for Government** as the sender. That accounts for your not having seen them before, since they were new in that release. If you sort mail with inbox rules, that sender name is the one to look for so that notices about incidents and updates don't get filed away unread.